**A crashed server still blocks the upgrade for a moment**

One of the servers behind a ski resort's lift-status assistant died abruptly during shutdown. The developer launched the upgrade a few seconds later, and the log answered `servers of another release are still running`, even though the process was gone.

Self-hosted Claude Managed Agents keeps counting a server as running for 20 seconds when it didn't shut down cleanly, so an upgrade started inside that window is turned away. The migration, the schema change that precedes server startup, was refused, and the database is unchanged.

To recover, go back to the upgrade's "Stop running work" step and repeat the procedure from there. Verify that every server stops. If any of them exited uncleanly, let 20 seconds pass before going on.